An online auction house has an agent convert hammer prices using a paid exchange-rate service. To get a prototype working, the developer pasted the service's key into the system prompt, and now wants a proper home for it.

Claude Managed Agents provides one: an `environment_variable` credential, meant for API keys that a job uses. It is stored in a vault, either an existing one or one made with `vaults.create()`, during session setup. Inside the sandbox, the container where the agent's tools run, only a placeholder is visible. The real key is substituted at egress, as the request leaves for the exchange-rate service.

The key can come out of the prompt. Two related points apply: vault credentials are write-only, and the service's host still has to be reachable under the environment's networking choice, which under `limited` networking means listing it in `allowed_hosts`.